**Q: `ignoreViolations` command patterns in the Anthropic Sandbox Runtime only see the first 100 characters of a command, right?**

A: Not as of v0.0.76. For an invocation wrapped without a `commandId`, the Anthropic Sandbox Runtime now reports the whole command as a violation's `command`, and `ignoreViolations` command patterns are matched against that whole text instead of its first 100 characters. As a result, an existing pattern can only suppress more violations than it did before, never fewer.

The 100-character cut still exists, but it applies only to the attribution key, the value under which violations are stored and looked up by `getViolationsForCommand` and `annotateStderrWithSandboxFailures`.